# Which MCP Proposal Covers Your JSON Schema Question?

Several Model Context Protocol (MCP) proposals, called SEPs, deal with JSON Schema 2020-12. This guide follows the way SEP-1613 (created 2025-10-06, status Final) divides the topics. SEP-1613 is a historical record, so consult the current MCP specification and its changelog for binding requirements.

**You want to know which dialect applies when a schema has no `$schema` field.** That is SEP-1613. It establishes the foundation: 2020-12 is the default for tool `inputSchema` and `outputSchema` and for elicitation `requestedSchema`.

**You want comprehensive support for 2020-12 features.** Look at SEP-834, titled Full JSON Schema 2020-12 Support. SEP-1613 fixes the default dialect and leaves that wider work to SEP-834.

**You are working with enums in elicitation schemas.** SEP-1330, Elicitation Enum Schema Improvements, is the relevant proposal. As SEP-1613 describes it, SEP-1330 proposes deprecating `enumNames`, a non-standard property, in favor of 2020-12 compliant patterns. Having 2020-12 as the default dialect directly enables that work.

**You wonder why the specification's own schema mentioned draft-07.** SEP-1613 raised this as an open question. When it was written, that schema referenced `draft-07`, the only version supported by `typescript-json-schema`, the package used to generate it. Three ways forward were listed: patching the generated schema to 2020-12 (as the proposal's pull request did), moving to a generator with 2020-12 support, or changing nothing. The author favored the patch for the short term, with a generator switch to follow.